**`/claude-api latency-optimize`**

`/claude-api latency-optimize` is a command added in version 2.1.319 of Claude Code, Anthropic's agentic coding tool. It works on code that uses the Claude API and does two things: it finds where that code makes people wait, and it tries faster settings against your eval.

```
/claude-api latency-optimize
```